**Claude Code keeps giving me `Subprocess initialization did not complete within 60000ms — check authentication and network connectivity`. I've checked my login and connection repeatedly. What am I missing?**

That exact wording is a sign of an old version, so update the Claude Code VS Code extension or the Agent SDK. Before VS Code extension v2.1.304 and TypeScript Agent SDK v0.3.304, the message contained this text when the default limit applied. In those versions, all hook time counted toward the initialization limit, which is the time the launched Claude Code process has to report that it's ready before the extension or application stops it.

In later versions, the message starts with `Subprocess initialization did not complete within` and the time limit, then gives what Claude Code reported.